The Airwallex Developer Model Context Protocol (MCP) server for Claude has three tools concerned with transfers and two concerned with payment links. Its transfer tools are `create_transfer`, `list_transfers` and `simulate_transfer_result`. Its payment link tools are `create_payment_link` and `list_payment_links`. These five are among the 12 tools shown on the server's Claude marketplace listing.